Claude Opus 5.6 is gated by a project-level condition when it is served through Claude Models on Google Cloud (Google managed), which Google operates within Agent Platform. The Google Cloud project must meet one of two conditions: data sharing is turned on, or zero data retention has been approved for Claude Opus 5.6. If the project meets neither, a request for this model, whose ID is `claude-opus-5-6`, comes back with a 403 error.